# Migration note: replacing the SDK tool runner with your own loop on the Claude API

The tool runner in the Claude SDK runs Claude's tool calls and returns their results without any loop code from you. A team gives it up when it needs custom control over how tools execute, for example to schedule each call through its own job system. This note lists the duties that then move into application code.

**Telling the two kinds of tool apart.** A response looks different depending on whether Claude used a server tool or a client tool. Claude runs a server tool internally and works the results into its reply. A client tool is one your code executes: the response ends with `stop_reason` equal to `tool_use`, and running the tool and reporting what happened falls to you.

**Preserving the assistant turn.** Start the next request with the earlier messages, then append the response's `content` as an `assistant` message exactly as received. That content may hold more than calls. A `text` block such as "I'll check the current weather in San Francisco for you." can precede the `tool_use` block for `get_weather`, and it goes back along with the call.

**Answering every call.** The `user` message that follows needs one `tool_result` block per `tool_use` block. A tool that crashed still gets an answer, and so does an invalid call. Mark either case by setting the optional `is_error` field to `true`.

**Keeping the tool list and the cycle going.** Send the same `tools` that the first request sent. When the new response arrives, read its `stop_reason`. A value of `tool_use` means another round of running tools and replying; any other value ends this cycle and needs its own handling.